**A personal connector stopped starting**

For months, Diego, a data journalist, ran his own local MCP server named `archive` in Claude Desktop on 3P. On Monday it didn't start, and it now shows "Replaced by organization’s server". He wants it back because it searches his personal notes.

His newsroom has deployed a managed MCP server, a connector that an administrator sends to users' devices, that appears in each connector list automatically and that users can't remove. When a user's local server has the same or a similar name as the organization's server, Claude Desktop doesn't start the user's server and shows that message.

Diego can use both servers by renaming his own in the file that **Edit config** opens. Because similar names also trigger the replacement, a clearly different name such as `diego-notes` suits better than a small variation on `archive`.